`claude mcp add-json <n> <json>` is a Claude Code command that first appeared in version 0.2.36, released on April 2, 2025. It added an MCP (Model Context Protocol) server from a JSON string, which the user supplied in the `<json>` position of the command. Its form at that release was:

```
claude mcp add-json <n> <json>
```